**Q: Can you show me what a Claude Code plugin looks like on disk, and what each file does once it's loaded?**

Take a plugin named `my-plugin`, whose directory contains these files:

```
.claude-plugin/plugin.json
skills/review/SKILL.md
agents/reviewer.md
hooks/hooks.json
.mcp.json
```

The first file is the manifest, and it sets the plugin's name to `my-plugin`. The skill in `skills/review/SKILL.md` runs as `/my-plugin:review`, which combines the plugin name with the skill name. `agents/reviewer.md` defines a subagent that Claude can delegate to. `hooks/hooks.json` holds hooks that run on lifecycle events. Finally, `.mcp.json` adds an MCP server that gives Claude tools. The directory can hold other components beyond these, and Claude Code installs and loads everything in it as one unit.